# Code review: cost logging in a Python Claude Agent SDK script

The submitted loop, which runs an agent that may spawn subagents:

```python
total = 0
async for message in query(prompt="Summarize this project"):
    if isinstance(message, ResultMessage):
        total += message.total_cost_usd
```

**Comment 1: unchecked optional.** In the Python SDK, `ResultMessage.total_cost_usd` is typed as optional. Adding `None` to a number fails. Test for `None` first, or write `message.total_cost_usd or 0`.

**Comment 2: summing running totals.** A `query()` call may yield more than one result message, and every one of them holds the running total for the call. The `+=` counts the same spend again with each result. The right figure is the last nonzero value. Both success and error results have the field, but a session crash can leave it zeroed on the final result, which must not overwrite a good value.

**Comment 3: no exception handling.** Wrap the iteration in try/except inside an async function.

Suggested revision:

```python
from claude_agent_sdk import query, ResultMessage
import asyncio


async def main():
    total = 0
    try:
        async for message in query(prompt="Summarize this project"):
            if isinstance(message, ResultMessage):
                print(f"Running total: ${message.total_cost_usd or 0}")
                if message.total_cost_usd:
                    total = message.total_cost_usd
    except Exception as error:
        print(f"Session ended with an error: {error}")
    print(f"Estimated total: ${total}")


asyncio.run(main())
```

**Comment 4: logging doesn't limit anything.** Subagent requests are counted in `total_cost_usd`, and this script only observes the amount. To bound what subagents can add, set the depth, concurrency, and spend limits on the query.

**Comment 5: labeling.** The revision prints "Estimated" because the value is a client-side estimate rather than billing data.